The dated model ID format applies to Claude models released before the 4.6 generation. On the Claude API it looks like this:

```text
claude-{name}-{major}-{minor}-{YYYYMMDD}
```

The final segment is the snapshot date, written as year, month and day with no separators. In `claude-haiku-4-5-20251001`, the name is `haiku`, the major version is 4, the minor version is 5 and the snapshot date is `20251001`.